`StreamResponse` in the Claude API Java SDK has the fully qualified name `com.anthropic.core.http.StreamResponse`. The `http` segment matters: the type is part of the `com.anthropic.core` family but is defined in its `http` subpackage, unlike `JsonValue` or `JsonField`, which sit directly in `com.anthropic.core`. The import statement spells out the complete path.

```java
import com.anthropic.core.http.StreamResponse;
```